**Agents in Slack channels with guests or other organizations**

*An agent shows `guest_policy` "allow". Does that give it full access in a Slack Connect channel we share with another company?*

No. In Slack Connect channels, which are shared with other organizations, "allow" gives at most "channel" access. The `guest_policy` field appears on the `ccr_agent_created` activity, which the Claude API's compliance feed (`GET /v1/compliance/activities`) records when a Claude Code agent is created. It says whether the agent responds in Slack channels that include guest users and in Slack Connect channels. The values are "allow", "restrict" and "channel". With "channel", the agent responds using only that channel's own content and configuration. When the agent inherits the default policy, the field is omitted.